**List organizations as a periodic check**

List organizations (`GET /v1/compliance/organizations`) in the Claude Compliance API tracks organization-membership changes when it is relisted periodically. Every pass must follow the `next_page` token through all pages. The Activity Feed supplies related membership events under four activity types:

- `org_deletion_requested`
- `org_deleted_via_bulk`
- `org_parent_join_proposal_created`
- `org_join_proposal_decided`